Hannah coordinates volunteers for a community theater and spends evenings building workbooks by hand: one tab for shifts, another for totals, formulas linking them, and colored header rows so that others can read it. Her nephew, who codes, wonders whether she could simply describe what she needs and have it built.

He can try this on his own computer with Anthropic's Excel Demo, an Electron desktop app built on the Claude Agent SDK. In the demo, Claude creates complex spreadsheets from the requirements a person gives. It works with Excel formulas, calculations and automatic recalculation, and it produces workbooks with several related sheets. The results can be styled with headers, colors, borders and formatting.

LibreOffice is an optional install used for formula recalculation. The Excel Demo is for local development only and should not be deployed to production or used at scale.